Dispatchers at a trucking firm want to ask about fuel card rules and see which wiki page each answer came from. The developer already has a search backend and expects to need some special registration before Claude can query it and attribute the hits.

On the Claude Messages API, an ordinary custom tool does the job. It has a name, a description and an input schema, and it is passed in the `tools` array of the request:

```json
{
  "name": "search_knowledge_base",
  "description": "Search the company knowledge base for information",
  "input_schema": {
    "type": "object",
    "properties": {"query": {"type": "string", "description": "The search query"}},
    "required": ["query"]
  }
}
```

The definition says nothing about citations. They come from what the application sends back: a `tool_result` whose content consists of `search_result` blocks, each with a `source`, a `title`, text blocks and `"citations": {"enabled": true}`. Citations are disabled by default, and mixing other block types into that `tool_result` returns a validation error.